During code review on a furniture store's order-troubleshooting agent, a reviewer stops at an unfamiliar string, `advisor-tool-2026-03-01`, sent with each Messages API request. The author added it so that the fast model could get a course correction from a more capable one, and the reviewer asks whether it is leftover debugging.

The string is a beta header. On Claude Platform, beta headers give access to experimental features and new model capabilities before those become part of the standard API. This one belongs to the advisor tool, which pairs a faster, lower-cost executor model with a higher-intelligence advisor model that supplies a plan mid-generation. The tool is in beta on the Claude API, Claude Platform on AWS, and Claude Models on Google Cloud (Anthropic managed). The header is required when a Messages API request includes a tool of type `advisor_20260301`, so the line stays, with a comment naming the feature it enables.